**Q: I was going to script around the openshell-policy quickstart: treat exit code 0 from `resume` as success and read all refusals from the ledger. Will that hold up?**

Neither assumption holds. `resume` exits 0 whether or not it freed anything, so the exit code does not confirm success. Refusals other than a stop are not written to the ledger, the quickstart's audit log, so it is not a full list of them. A related open point in the same claude-quickstarts architecture document affects long-running hosts: OpenShell sandboxes are never deleted. The document suggests that the collector, which reads the gateway's stream, could follow only running sandboxes and let go of a stream once a stopped sandbox has drained.